**Worked example: fixing a vanilla JavaScript Zoom App**

A developer builds a Zoom App, a web app that runs inside the Zoom client, and loads the Zoom Apps SDK from its CDN. Guidance from the `zoom-apps-sdk` skill in Anthropic's knowledge-work-plugins repository resolves each problem in turn.

The first error is "SyntaxError: redeclaration of non-configurable global property". The script had declared `let zoomSdk`, but the CDN file already defines `window.zoomSdk` globally. Renaming the variable to `sdk` fixes it.

Next, the page throws an error in an ordinary browser, because the SDK functions only inside Zoom. The developer adopts the skill's fallback pattern of try/catch around `config()`, startup on `DOMContentLoaded`, and a 3-second check for a missing SDK object:

```javascript
let sdk = window.zoomSdk;

async function init() {
  try {
    const configResponse = await sdk.config({
      capabilities: ['shareApp', 'getMeetingContext', 'getUserContext'],
      version: '0.16'
    });
    console.log('Running context:', configResponse.runningContext);
  } catch (error) {
    showDemoMode();
  }
}

function showDemoMode() {
  document.body.innerHTML = '<h1>Preview Mode</h1><p>Open this app inside Zoom to use.</p>';
}

document.addEventListener('DOMContentLoaded', () => {
  init();
  setTimeout(() => { if (!sdk) showDemoMode(); }, 3000);
});
```

Inside Zoom, the panel is blank, which is what happens when the domain is not allowlisted. The developer reviews the skill's prerequisites: "Zoom App" type in the Zoom Marketplace, a Client ID and Secret with Zoom Apps scopes, a web application (Node.js with Express recommended), Node.js 18+ for the backend, ngrok or an HTTPS tunnel for local work, and the domain on the Marketplace allowlist. Adding the ngrok domain completes the list.

Once the app loads, `runningContext` identifies the surface, with values such as 'inMeeting', 'inMainClient', 'inWebinar' or 'inImmersive'. A later `getMeetingContext()` call returns an object with the meeting ID in its `meetingID` field.